Developing a new research idea involves four jobs in Anthropic's bio-research plugin: strengthening the idea, managing its risks, defining success metrics, and deciding what stays fixed versus flexible. Each job has a module. Refinement belongs to Intuition Pumps (Skill 1), risks to Risk Assessment (Skill 2), metrics to Optimization Function (Skill 3), and the fixed-or-flexible decision to Parameter Strategy (Skill 4). Together they form the "Pitch an Idea" workflow of the scientific-problem-selection skill in the anthropics/knowledge-work-plugins repository.